**Separating tolerated gaps from real passes**

A `passed` rating from the Claude Compliance API Security posture endpoint can cover a control where someone chose to tolerate a risk. This Python line picks those entries out of the parsed response:

```python
accepted = [c for c in posture["controls"]
            if c["status"] in ("attested_accepted_risk", "failed_check_accepted_risk")]
```

The first status belongs to manual controls and the second to automatic controls whose check fails; both include the attestation object. They result from an Accepted risk attestation in effect. The filter does not match an automatic control whose check passes on the accepted value, because that control keeps its check's `status` and has a `null` `attestation`.